**Questions and answers on setting up employment-legal**

These answers concern the `cold-start-interview` skill, which configures the `employment-legal` plugin in Anthropic's anthropics/claude-for-legal repository.

*In what order does setup run?* Part 0, on role and integrations, opens the interview. Questions about states and countries, hiring and termination review triggers, and severance practice come next. After those, the handbook and three termination memos are read, the jurisdiction-specific escalation table is built, and the configuration file is written.

*What does the full path add?* Described as 15 minutes, it adds real termination review triggers and high-risk flags drawn from prior memos, offer-letter and severance templates, state-specific handbook supplements, worker-classification defaults and leave-tracker integration. `/employment-legal:cold-start-interview --full` runs it at any time, and `/employment-legal:cold-start-interview --redo <section>` repeats one part.

*Why might the plugin be unable to read documents in Downloads?* It may be project-scoped, which limits reading to the current directory. When the working directory is inside a project, the skill has Claude say so once and wait for a choice: keep project scope and move files into the folder, or pause and reinstall user-scoped per QUICKSTART.md. The check is skipped silently in the home directory.

*Which questions are not repeated?* If the company profile shared by the legal plugins exists, the skill should not re-ask practice setting, company name, industry, what the company sells, size, jurisdictions, regulators, risk appetite or escalation names. Playbook positions, review framework, house style and supervision model stay per-plugin.

*What happens to a configuration in the old cache folder?* A CLAUDE.md free of `[PLACEHOLDER]` markers at `~/.claude/plugins/cache/claude-for-legal/employment-legal/*/CLAUDE.md` is copied to `~/.claude/plugins/config/claude-for-legal/employment-legal/CLAUDE.md` when none exists there, and the user is told what was migrated.